A wedding planner downloads a copy of her Claude data and looks through the list of artifacts for a seating chart template that she made in a chat in the spring of 2026. It isn't listed, although newer ones are. The artifact list in a Claude data export omits legacy artifacts, meaning those made in a chat before September 16, 2026. Her template falls in that group.

The text of a legacy artifact is usually in its chat, so she should look in the conversation where the template was made. The export includes her conversation data. The list also leaves out deleted artifacts, which explains why a vendor checklist that she deleted last month doesn't appear in it.